**Briefing: How EvenUp Uses Claude Inside Its Own Company**

EvenUp is a North American legal AI startup whose platform serves personal injury law firms, from solo practitioners to multi-state practices. Claude models do the reading, extraction and reasoning in that platform, and EvenUp adds personal injury data, domain expertise and automated workflows. Anthropic's customer case study on the company also describes how EvenUp's own staff work with Claude.

*Adoption.* At the time of the case study, 200+ EvenUp employees were using Claude Enterprise, the offering for putting Claude to work across an organization. Claude Code was spreading through the company's engineering group.

*Project one: cost and forecasting.* The team led by Emre Yamangil, Principal Machine Learning Engineer at EvenUp, used Claude to build an AI cost-and-forecasting system. The case study reports that this system now steers the company's model decisions. EvenUp tracks the cost of every task, so a spike in spending traces to its source within a day.

*Project two: agents that debug agents.* The same team used Claude to build a set of agents with one assigned job, which is debugging EvenUp's other agents.

*Why the two projects exist.* Yamangil said that neither tool would have received dedicated people under ordinary staffing. "Neither project would have ever been staffed on its own," he said. "Both exist now." The remark covers both the cost-and-forecasting system and the debugging agents, which Yamangil's team built with Claude for EvenUp's internal use.